**Self-correction: the most common Claude prompt chain**

Self-correction is the most common pattern of prompt chaining, which means dividing a task into sequential Claude API calls. It has three steps:

1. Generate a draft.
2. Have Claude review the draft against criteria.
3. Have Claude refine the draft based on that review.

Every step runs as its own API call. That separation lets the application log a result, evaluate it, or branch at any point in the chain.